**Parent org plus siblings. One child gets EFS. Does the Compliance API cascade?**

Not through the parent relationship. When a Claude Console organization gets access to Enterprise Frontier Safeguards (EFS, in beta), including on Claude Platform on AWS, the Compliance API turns on for it and starts recording activity. If that organization has a parent organization, the Compliance API doesn't spread up to the parent or across to the other organizations under the same parent.

A different link does matter, though. Accepting the EFS terms also turns on the Compliance API for any other eligible organization linked to your Verification Portal profile, and an organization linked afterward can get it too.